**Contact Manager for GoHighLevel: An Overview**

Contact Manager for GoHighLevel is a plugin in the Claude marketplace. It is made by MakeBox AI, whose developer tier is Verified. On the marketplace, that label marks plugins from developers whose identity Anthropic has verified.

The plugin's purpose is to keep GoHighLevel contacts clean and easy to use from the chat. The work falls into a few kinds: finding people and segments, viewing one full contact card, spotting duplicates and empty fields, adding new contacts, and changing tags or fields for many people.

Two kinds of component make up the plugin. The first is a single connector, named Makebox Ghl, which connects to mcp.makebox.ai. The second is a set of seven skills, each of which describes one job and when to use it:

1. add-contacts
2. change-many-contacts
3. contact-card
4. fill-empty-fields
5. find-contacts
6. find-duplicates
7. more-gohighlevel-tools

Six of these skills deal with contacts, but the plugin's reach is wider than its name suggests. MakeBox AI states in its listing that users get all MakeBox tools for GoHighLevel, not only the contact tools. It counts more than 700 actions, covering conversations, calendars, deals, workflows, invoices, emails, social posts, AI agents and more.